**One opening sentence, rare updates, outcome first**

A lean communication pattern for an agent has three parts: a single sentence ahead of the first tool call, short updates reserved for important findings or a change of direction, and a final message that opens with the result. Spelling out a pattern like this in the prompt reduces narration from Claude Opus 5. The guidance is useful because Claude Opus 5 narrates readily, previews its next actions, and often writes more per message in agentic sessions than earlier models.